**Changing models partway through a spoken conversation with Claude**

Someone talking aloud with Claude Haiku may want to move to Claude Sonnet or Claude Opus mid-conversation. A paid plan is required for that move, because those two models come only with paid plans in voice mode. The switch among the three models is made from the model picker in Claude's voice mode, as Anthropic described in its beta update dated July 23, 2026.